**I'm writing a typed struct for the items that Bedrock returns when I list memory versions. What fields should it have?**

Every item in the `data` array from List Memory Versions (Claude API, beta, on Amazon Bedrock) has `type: "memory_version"` plus twelve fields: `id`, `content`, `content_sha256`, `content_size_bytes`, `created_at`, `created_by`, `memory_id`, `memory_store_id`, `operation`, `path`, `redacted_at` and `redacted_by`.

Make six of them nullable. `content`, `content_sha256` and `content_size_bytes` are `null` when `operation` is `deleted` or the version is redacted, and `content` is also `null` with `view=basic`. `path` is `null` when the version is redacted. `redacted_at` and `redacted_by` are `null` until a redaction happens. `created_by` is an object describing who made the change, and its shape depends on the kind of actor.